**Q: I'm new and a bit nervous about an AI touching my files. Can I make Claude Code check with me before it changes anything?**

Yes, that's what manual mode is for. With it on, Claude asks before changing a file and before running most commands. Note the word "most": not every command triggers a question.

You have two ways to switch it on. Press Shift+Tab until the status bar shows "manual mode on," or, in Claude Desktop, choose "Manual" in the mode selector.

You may need to make this switch yourself, because new terminal and VS Code sessions start in auto mode by default. In auto mode Claude skips routine prompts while a separate model, the classifier, checks actions such as shell commands and network requests.